**How to produce a first set of Word documents with `k12-lesson-plan-creation`**

These steps follow the Word path of the `k12-lesson-plan-creation` skill in anthropics/k12-teacher-skills, the route that delivers lesson materials as editable Word files. They are the skill's instructions to Claude. `lesson.json` is the file that the documents are rendered from, and `$OUTPUT_DIR` is the directory that receives the rendered files.

1. **Check the input.** By this point `lesson.json` exists, having been written in the skill's step 5a. Before rendering, Claude reads the part of `references/lesson-json.md` titled "Word path only", which explains how the renderer reads headings, labels, blocks, print-safety and `theme`. It adjusts `lesson.json` if needed. The page-layout skeletons in the subject file apply as written.

2. **Render everything at once.** A single command, run in the same turn, produces all of the Word documents:

```bash
bash scripts/render_all.sh lesson.json "$OUTPUT_DIR"
```

3. **Verify the output.** Claude lists `$OUTPUT_DIR` and confirms that each document has two files, its `.docx` and its `.html`. When either one is missing or tiny, the script is run again.

4. **Hand the documents over.** The Word documents go to the teacher together. The lesson plan is attached last, since chat surfaces stack attachments newest-first and the final attachment lands on top.